**Q: I keep seeing "working group" mentioned around the Model Context Protocol. Is that just a discussion club, or do these groups actually ship anything?**

They ship things. A Model Context Protocol (MCP) working group exists to deliver concrete outcomes, such as SEPs, extensions, and code. A working group also has a formal structure: each one runs under a charter, and the charter sets three things, namely the group's scope, its leads, and its operations. When you want to know what a particular MCP working group covers, who leads it, or how it is run, the charter is what defines those answers. MCP also has a charter template that covers how to submit a charter.